Code with Claude: Extended was positioned by Anthropic as a counterpart to its Code with Claude event. In presenting the Tokyo edition of 11 June 2026, Anthropic drew the distinction in two sentences: "Code with Claude is where you hear what's new. Extended is where you see it in the wild." Extended was the second event, meant just for independent developers and early-stage founders.